During a reorganization, administrator Yusuf is asked to stop people from starting new conversations with Claude in any channel that spans several workspaces of the company's Slack Enterprise Grid. Removing it channel by channel would take days.

One Claude Tag switch covers these channels. Yusuf goes to **Claude's access > Channels > Slack** and turns off the enable switch at the top of the **General** tab. Claude then doesn't answer a new mention from any workspace in those shared channels, even where a workspace's or channel's own switch is on.

Two effects matter before he flips it. Existing work isn't cut off: threads Claude already joined, and routines, can keep running. The change also reaches beyond the shared channels, stopping Claude in the company's other channels, except in workspaces and channels whose own switch is on.